**Q: Why fork a Slack bug thread to another channel? Won't the people who reported it lose track of what's going on?**

They won't. When you fork a thread with Claude Tag's `!fork` command, the original thread receives a link to follow, so the reporters can keep up. The benefit goes to the team that owns the code: with the fix prompt placed in the fork, Claude's work unfolds in their channel, and they can watch it happen. That suits a report that landed in a general channel but belongs to a specific team. Forking works only when both channels are public and when you and Claude are both in the target channel.